When a computer in a third-party Claude Desktop deployment moved to a new organization, more of the user's work could follow it from v2.31226.0 (2026-10-08). Saved skills, uploaded plugins and the scheduled tasks of Cowork and Code came along, as did Cowork's memory, global instructions, projects and artifacts. Optional plugins the user had on were covered in two cases in that release: those from the organization's plugins directory, and those from a marketplace served at the gateway's or bootstrap server's own address. The setting behind this transfer is `claudeAiImport.automatic3pImport`.